A museum audio-guide chatbot rebuilds its Claude API request from a template on every turn. After a refactor the system prompt reads the same to a human, yet one request gains an extra space near the top, and the visitor's entire conversation is billed as new cache writes.

The prompt cache compares bytes, not meaning. It matches a prefix of the request in a fixed order: tools first, the system prompt second, messages last. Wherever a difference appears, everything after that point is invalidated, and the affected part of the prefix gets written to the cache again instead of being read from it.

So the stray space in the system prompt costs every message behind it, while a changed tool definition would invalidate the system prompt and the messages as well. The template should emit identical bytes for everything already sent.